**Q: What does Anthropic's Enterprise AI Transformation Guide say a successful AI pilot should achieve?**

A: It should do two things at once. In "Step 2: Launch a pilot" (Chapter 03), the guide says successful pilots deliver quick wins while building organizational capability. To get there, the chapter gives three pieces of advice: choose projects carefully, showcase cross-functional potential, and learn rigorously from every experiment. The rest of the chapter follows that order. It covers how to select projects and staff the pilot team, how to share results across business functions and handle common obstacles, and how to run a post-mortem review once each pilot concludes.